A freelance developer named Tomás clones a new client's repository most weeks and lets Claude Code work in auto mode, one of its permission modes. In his own configuration, outside any project, he has switched off the check that auto mode runs on the server. He worries that a cloned repository, or a plugin he tries out, could reverse that choice.

As of Claude Code 2.1.319, neither can. That release changed auto mode so that a project's settings files or a plugin can no longer switch its server-side check back on once the user has switched it off outside the project. The condition is where the choice was made: the protection applies to a switch-off made outside the project. Tomás needs version 2.1.319 or later and can leave his setting where it is.